**Half my team carries Android phones. At which Claude app version does chat search stop putting their words in the request URL?**

At 1.261123. Claude for Android 1.261123 or later keeps chat search terms out of the request URL, while every earlier version sends them there.

That matters for a Claude Enterprise organization with a customer-managed encryption key (CMEK), because text in a URL might be recorded in logs outside your key. Have anyone on an older build update the app. The update addresses chat search only: the search panel in the app's side menu looks up items by name and is a separate case that sends typed terms in the URL.